A crossword publisher paused its editors' client app so that it could enable file attachments for a puzzle-checking agent. The server log reports healthy storage, and the developer has a finger on the switch that lets editors back in.

One check remains. After the restart that turns on the Files API (in preview) for self-hosted Claude Managed Agents on Docker Compose, two logs have to look right before clients start again:

```bash
docker compose logs cma-server | grep 'file store'
docker compose logs sandbox
```

The first prints the server's startup test of its file store, which has passed when it says `the file store works: the server wrote, read and deleted an object`. The second, from the sandbox service, should show `sessions get their files under /mnt/session`. The editors' app comes back on only after both checks pass, and both are repeated whenever `files.store` changes.